# Deciding whether to take "AI Fluency for educators"

"AI Fluency for educators" is a Claude Academy course from Anthropic. Four questions help determine whether it is the right course to take now.

**Does your role match the audience?** The course is written for faculty, instructional designers, and education leaders. It helps them apply the 4D AI Fluency framework (Delegation, Description, Discernment, and Diligence) to course design, learning materials, and teaching practice.

**Do you already know the framework?** Foundational AI Fluency concepts get only light coverage here. If you want a deeper understanding of them, complete the earlier course, "AI Fluency: Framework & Foundations", before you begin the educator-focused one.

**Do you have real teaching work and a tool to practice with?** Two things are recommended: active teaching or curriculum development responsibilities, and access to an AI chat tool for hands-on practice. The tool does not have to be Claude. The examples use Claude.ai, but any chatbot will work.

**Can you spare the time?** Plan for about 1.5 hours, which covers a course with 1 quiz. Once you finish, you have the opportunity to take a final assessment and earn a completion badge.

| Your situation | What to do |
|---|---|
| Lecturer who has completed "AI Fluency: Framework & Foundations" | Start "AI Fluency for educators" |
| Instructional designer who is new to the 4Ds and wants depth | Take "AI Fluency: Framework & Foundations" first |
| Education leader who uses a chatbot other than Claude.ai | Take the course and practice in that chatbot |